**Is there a way to pause a Claude API key for a while and bring it back later?**

Yes, with the disable and enable endpoints in the Claude API's Organization group:

```
POST /v1/organizations/api_keys/{api_key_id}/disable
POST /v1/organizations/api_keys/{api_key_id}/enable
```

Disable API Key turns the key off, and it stays off until it's enabled again. Enable API Key turns a disabled key back on. Both calls use `POST`, both identify the key through `{api_key_id}` in the path, and they differ only in the final path segment.